Two complaints land on a platform engineer's desk the same morning. One teammate on Claude Code's native build cannot use the company's MCP server, which uses the SSE transport. Another, who keeps a heavily customized ripgrep configuration, says Claude Code's Search comes back empty for strings that plainly exist in the repository.

The engineer, Sasha, finds both on an older release, and a single update covers them. Claude Code 2.0.30 (October 30, 2025) enabled SSE MCP servers on the native build. It also removed support for custom ripgrep configuration, which resolved an issue where Search returned no results and config discovery failed.

Sasha has each person run `claude --version` and move to 2.0.30 or later. She warns the second teammate about the trade-off: since that release removed the support, he should not expect Claude Code to honor his custom ripgrep configuration.